The MCP toolset of the anthropics/commerce-agents merchant agent on Managed Agents is deny-by-default. A tool added to the server cannot be used until the manifest enables it. Among the enabled tools, reads and the `stage_*` tools run without confirmation, since staging records a proposal and changes nothing live, and `discard_change` runs that way too. Two tools, `apply_change` and `save_memory`, are set to `always_ask` and pause for confirmation.